**Accept and cancel keys for inline `Ctrl+R` search in Claude Code**

In Claude Code's classic renderer, five keys end the inline reverse history search that `Ctrl+R` opens. `Tab` or `Esc` accepts the current match and lets you continue editing it. `Enter` accepts the match and executes it immediately. `Ctrl+C` cancels the search and restores your original input. `Backspace` also cancels when the search is empty.